**Worked Example: One Team Using the Claude Add-ins from Inbox to Deck**

Consider an organization on the Enterprise plan that wants its staff to use Anthropic's add-ins Claude for Outlook, Claude for Word, Claude for Excel and Claude for PowerPoint. The example follows two people, an admin and an analyst.

The admin acts first. Deployment runs through the Microsoft admin center, and Microsoft AppSource is where the admin gets the four add-ins.

The analyst then works through the sequence that Anthropic uses to describe the add-ins:

1. In Outlook, the analyst triages an email with Claude.
2. In Word, the analyst drafts the memo.
3. In Excel, the analyst builds the analysis.
4. In PowerPoint, the analyst turns it into a deck.

Four apps are involved, but there is only one conversation. Anthropic states that Claude holds on to the conversation's context when a user switches between these apps, so on reaching Word, Excel or PowerPoint the analyst does not need to describe the task a second time.

The organization's plan matters for the last part of the example. Because it is on Enterprise, it has the option to stream data from the add-ins to its own OpenTelemetry collector, the receiving point for that stream. Anthropic lists prompts, tool calls and document references as what can be streamed. If the organization uses this option, those three kinds of data flow to a collector that belongs to the organization.